Before the Owner of a catering company's Claude Enterprise organization submits a Google Cloud KMS key, she writes two columns on a whiteboard: what to do if it works and what to do if it doesn't.

Adding a customer-managed encryption key (CMEK) in claude.ai ends in one of two messages, after a check that can take up to 30 seconds.

**Encryption key configured.** means the key was added. She clicks **Done**, and the key protects data written from that point forward. Because the key turns off or changes some features for every user, her follow-up is to tell staff which features changed. A successful add can't be undone.

**The encryption key couldn't be added.** means she has to find the cause and retry. One thing to check is whether the key has the **Organization label** shown in the dialog box.